**What `ant apply` leaves out**

`ant apply` is the Anthropic CLI command for keeping Managed Agents resources in version control. It syncs agents, environments, skills, memory stores, vaults and deployments from files in a repository. Three kinds of object are outside its scope: credentials, uploaded files and sessions. For credentials, this holds even though the vault that contains them can be defined in a file and applied.